**Q: My MCP server runs fine, but Claude keeps picking the wrong tool or passing odd arguments. Where should I start looking?**

Start with the tool descriptions and parameter schemas. The `build-mcp-server` skill, part of the `mcp-server-dev` plugin in the anthropics/claude-plugins-official GitHub repository, ships a tool-design reference that says most MCP integration bugs trace back to vague descriptions or loose schemas. Its reasoning is that schemas and descriptions are prompt engineering. Both land directly in Claude's context, and the reference says they determine whether Claude picks the right tool with the right arguments. A description that says too little, or a schema that accepts too much, is therefore the most likely cause by that reference's account.